**Q: We have two automations working the same queue of limit requests. If one approves a request and the other then denies it, does the denial override the approval?**

It doesn't. The Claude Enterprise Admin API (public beta, for Enterprise organizations with usage credits enabled) rejects a denial of an already-approved spend limit increase request. `POST /v1/organizations/spend_limit_increase_requests/{spend_limit_increase_request_id}/deny` returns 400 with:

```
spend limit increase request is already approved
```

Denying a request that was already denied gets a different result: 200 with the existing resource. The two responses let automation tell a retry from a conflicting decision. A 200 means the request is in the `denied` state you wanted, while this 400 means an approval was recorded before your denial arrived.